Each morning a data engineer opens a new coding session and retypes the same three rules about how her team names tables. She wants one place to state them once. In a Claude Code project that place is CLAUDE.md, a file of project instructions. Michael Carpenter, the Twilio Director of Product who built the Feature Factory development system with Claude Code, calls CLAUDE.md the most powerful tool available, and his reason is mechanical: it loads into context every session. In his words, "Every instruction there applies everywhere, automatically." He raised the point while arguing that better communication with the AI usually fixes more than extra infrastructure does. For the engineer, the step is to move the three naming rules out of her morning message and write them in CLAUDE.md, where each new session will load them.